**Q: Zoom Probe SDK: which call runs the full network diagnostic, and where do results come back?**

In the Zoom Probe SDK (`@zoom/probesdk`), the comprehensive network diagnostic runs through `startToDiagnose` on a `Prober` instance. It takes four arguments: `jsUrl`, `wasmUrl`, a `config` object and a callback. Results arrive in two ways. Awaiting the call gives you the final report, and the callback receives `stats` objects while the diagnostic is still running. The Zoom plugin in Anthropic's knowledge-work-plugins repository shows the call like this in its Comprehensive Network Diagnostic Pattern example:

```javascript
const report = await prober.startToDiagnose(jsUrl, wasmUrl, config, (stats) => {
  statsHistory.push(stats);
});
```

Here `report` holds the final result, and `statsHistory` is an array collecting the interim stats.